**Q: Can we run Claude Managed Agents in an Enterprise Frontier Safeguards workspace, and would the sessions be zero retention?**

Support is partial. Claude Managed Agents sessions can run in some workspaces that use Enterprise Frontier Safeguards (EFS), so check whether yours is one of them.

Where they do run, sessions aren't eligible for Zero Data Retention (ZDR). Anthropic stores each session's data, and that includes its prompts and responses. EFS doesn't cover this data.

This matches the general scope of EFS, which is in beta: it covers Messages API requests in a configured workspace, and it excludes data that Claude Platform features store for their own use. Managed Agents sessions are one such case.